**I'm new to administering Claude and was asked for our "org UUID" so the network team can set up Tenant Restrictions. Where is it?**

The location depends on the kind of organization you belong to. Tenant Restrictions limit a corporate network to approved Claude organizations, and the UUID is how yours gets onto the allowlist in the `anthropic-allowed-org-ids` header.

On an Enterprise plan, look for the label Organization ID, which appears in two places. One is Settings > Account. The other is Organization settings > Organization and access, where you scroll to the bottom of the page.

In a Console organization, the ID is in Settings > Organization.

If your company uses or is setting up Centralized Management, the network team also needs your parent organization ID for the header.